The system prompt is where most of the improvement comes from in the Chief of Staff breakout of Anthropic's agent-sdk-workshop, an exercise in building an agent that briefs a startup CEO. It is edited in `config.py`. The workshop's iteration loop has you edit the prompt, run the agent, read the output, and then edit the prompt again. The agent should be run after each change.